**The preserved-thinking verdict comes before output**

The preserved-thinking check, which matches each replayed `thinking` block against the conversation sent to the Claude API on models such as Claude Opus 5.5, is settled before the first output token is generated. A request resent purely to observe that verdict has little use for a long answer. The Python replay script `drop_block_probe.py` takes advantage of this and limits `max_tokens` to 16 by default. Each replayed `/v1/messages` request is billed regardless of the short output.